**A separate installation level for each plugin in a marketplace**

Joanna curates her agency's plugin marketplace for Claude Desktop. She wanted one plugin treated differently from the rest and was about to split the marketplace in two.

Claude Desktop v20.3155.1 (2026-12-24) made that unnecessary. In an entry of `allowedPluginMarketplaces`, the field `installationPreference` gained the value `by_plugin`. With it, `plugins` sets a level for each plugin, and `*` covers all the others. Joanna names her one plugin and uses `*` for the remainder.

The release came with three cautions:

- All devices should be updated first. An older version adds no plugins from such an entry and keeps those that it has.
- Claude Code in a terminal didn't yet read such an entry.
- Using `by_plugin` in a Claude apps gateway's `gateway.yaml` stopped the gateway from starting.